Having finished audio in her Windows Zoom client, Ingrid moves on to text messages. She wants to know which file to open and which calls send and receive them.

The Zoom plugin's architecture guide says that chat in the Zoom Windows Meeting SDK is declared in `meeting_chat_interface.h`. As with audio, the header holds a listener interface and a controller interface:

```cpp
class IMeetingChatCtrlEvent {
    virtual void onChatMsgNotification(IChatMsgInfo* chatMsg) = 0;
    // ... more methods
};

class IMeetingChatController {
    virtual SDKError SetEvent(IMeetingChatCtrlEvent* pEvent) = 0;
    virtual SDKError SendChatTo(const wchar_t* receiver, const wchar_t* content) = 0;
    // ... more methods
};
```

Incoming messages reach the listener, `IMeetingChatCtrlEvent`, through `onChatMsgNotification`, which receives an `IChatMsgInfo*`. The controller, `IMeetingChatController`, registers that listener with `SetEvent` and sends with `SendChatTo`, whose receiver and content are both wide-character strings. The guide notes that both interfaces have more methods.